A community theater's production assistant needs a script file, the repository for the ticketing website, notes remembered from past shows, and a login for an external scheduling service reached through an MCP server. The developer has been pasting all of it, password included, into the opening message.

Claude Managed Agents gives these inputs their own places on the session, the stateful interaction with an agent created at `/v1/sessions`. Files, repos and memory stores are resources, and they are attached at startup. MCP credentials are handled differently: the session holds vault IDs, which are references to the credentials.

So the script, repository and notes go in as resources when the session starts, and the scheduling login is referenced through `vault_ids`. That field is create-only, and update requests that set it are rejected. The MCP server itself is defined on the agent that the session references.